**Q: In the law-student flashcards drill, I assume a half-right answer knocks the card down a bucket just like a wrong one. True?**

No, those are handled differently. In the flashcards skill of the law-student plugin (Anthropic's claude-for-legal repository), each card sits in a bucket that marks its progress: new, learning, review or mastered. A `partial` self-assessment leaves the card in the same bucket and schedules its next review for +1 day.

Demotion happens with `wrong` or `don't know`. Either one moves the card down one bucket and sets the next review at today +4 hours. For `wrong`, the skill spells out the moves: review → learning, learning → new, and a card already in new stays in new.